**Q: With an `environment_variable` credential in a Claude Managed Agents vault, the agent itself never sees the secret. Have I got that right?**

Yes. The credential is keyed by `secret_name`, stored as an opaque placeholder and substituted only at egress, in the outbound request.

An optional `injection_location` with the shape `{header, body}` scopes where substitution happens. The API default is both, while credentials created in the Console use the header only. The credential has its own `networking.allowed_hosts`, controlling which hosts the secret is used for. That list is separate from environment-level networking, and both must allow the host.

This credential type is not yet supported on self-hosted environments, and it breaks SigV4 and other signature-based clients.